**Couldn't an MCP server just label a request as "slow" so my host app knows what to show? Why a whole task mechanism?**

A label covers only part of the need. SEP-1686, the Model Context Protocol proposal created 2025-10-20, agreed that servers and clients must be able to communicate how a request is expected to execute. Without that, a host application can't make an informed UX choice among blocking, showing a spinner, or letting the user carry on working.

An annotation could warn that a request might take a long time. It offers no way to actively check status, though, and no way to retrieve the result afterward. The task primitive, with a task ID for querying state and results, was designed to supply those. SEP-1686 is a historical record of an experimental feature.